A translation agency already has an encryption key in Google Cloud and would like to reuse it for its Claude subtitle tool. The developer asks whether a fresh key is required.

An existing key works for customer-managed encryption keys (CMEK) with Google Cloud KMS, provided the organization label is added first. Every CMEK key must carry the label `anthropic-org-<ORGANIZATION_UUID>` with the value `true`. The placeholder is the Anthropic organization ID, in lowercase and without the `org_` prefix. Verification in Claude fails without this label.

This gcloud CLI command adds it and keeps the key's existing labels:

```bash
gcloud kms keys update <your-key-name> \
  --project=<your-project-id> \
  --location=<region> \
  --keyring=<your-keyring-name> \
  --update-labels=anthropic-org-<ORGANIZATION_UUID>=true
```

The other values appear in the key's full resource name. After labeling the key, the developer goes on to grant Anthropic's service account access.